The server API key is the credential that authenticates requests to your server in self-hosted Claude Managed Agents, where "your server" means the Managed Agents service as you run it, with its own database. It has three kinds of holder: your applications, the `ant` CLI, and the admin CLI. That last tool, `cma-server-admin`, creates environments and their environment keys.